**Why editing history breaks thinking blocks on Claude Sonnet 5.5**

Appending one word to an earlier user message, rewording the system prompt or changing the `tools` array each has the same effect on Claude Sonnet 5.5: thinking blocks generated before the change become stale, even when they are sent back untouched. Each block is bound to everything that preceded it, called the conversation prefix. Whether the Claude API enforces this with a 400 depends on the account's creation date (default from August 31, 2026) or a beta opt-in. The Python history below mismatches because `question` was altered after Claude produced `response`.

```python
edited_history = [
    {"role": "user", "content": question + " Thanks!"},
    {"role": "assistant", "content": response.content},
    tool_result_turn,
]
```